# Troubleshooting by symptom: Claude Code 2.1.309 and 2.1.310

Several improvements in these two releases of Claude Code, Anthropic's agentic coding tool, affect what a failure looks like. Find the symptom, then check the version.

**The sandbox does not start on Ubuntu.** One cause is Ubuntu's AppArmor restriction on user namespaces, which can stop bubblewrap from starting the sandbox. From 2.1.310 on Linux, run `/sandbox` or read the startup warning. Both name the restriction and how to lift it when it is responsible.

**A Bash command stops partway because the disk is full.** Since 2.1.309, a command cut off this way says so and names the folder to free up.

**Claude Code starts on a full temp volume.** Version 2.1.309 replaced the raw ENOSPC error with a clear message.

**A mod's image appears only as text inside tmux.** A mod's `Image` had shown only its `alt` text there. Release 2.1.310 improved it to draw inside tmux with `allow-passthrough` and `focus-events` on, in kitty, Ghostty, and iTerm2 3.5+ with fullscreen rendering. Check those two tmux settings, the terminal and the rendering mode.

**An MCP tool call times out in a non-interactive session.** If the server's elicitation was still unanswered when time ran out, the 2.1.310 error text applies. It informs Claude that no answer came and tells it not to repeat the call.